A developer at a newsroom has a shortlist of its heaviest Claude Enterprise users and needs the cap for each. Her draft loops over the names and makes one request per reporter.

The Spend Limits API returns effective limits, the caps that actually apply to members, in batches. Pass several IDs in `user_ids` using the Python SDK's `client.beta` namespace:

```python
client = anthropic.Anthropic()

effective_limits = client.beta.organization.spend_limits.effective.list(
    user_ids=["user_01AbCdEfGh", "user_01JkLmNoPq"], limit=100
)

for effective_limit in effective_limits:
    scope = effective_limit.scope
    if scope.type == "user":
        amount = effective_limit.amount or "unlimited"
        print(f"{scope.user_id}: {effective_limit.period_to_date_spend} of {amount}")
```

For rows where `scope.type == "user"`, `scope.user_id` names the member, `amount` is the cap, and `period_to_date_spend` is the spend so far in the period. The call needs an Enterprise Admin API key with `read:spend_limits` and works for Claude Enterprise organizations only.